On his first day in the MCP Contributor Discord, the chat server for people working on the Model Context Protocol (MCP), Rafael faces a long channel list. He has been clicking into channels at random to learn what each one covers.

The names follow a pattern that saves him the effort:

- `#general` is for project-wide discussion.
- `#<name>-wg` belongs to a working group.
- `#<name>-ig` belongs to an interest group.
- `#<lang>-sdk-dev` belongs to an SDK, with the language at the front.

Other MCP projects have a channel too, such as `#inspector-dev`. If Rafael wants to help with an SDK, he looks for his language followed by `-sdk-dev`. A topic that touches the whole project goes in `#general`. In any of these channels, responses are best-effort.